The alerts table in the `oncall-handoff` report template (Anthropic's claude-tag-oncall plugin) has four columns:

```
| Alert | Count | Actionable? | Verdict |
|---|---|---|---|
| `<monitor name>` | `<n>` | yes / no / once | `<what it meant, or a tuning proposal>` `<thread link>` |
```

It lists the monitors behind most of the fires, usually a handful, followed by one aggregate line for the remainder. Every row links the Slack thread where the alert was handled, plus the incident channel when one exists. "Actionable" means that a human did something other than acknowledge.